Worker authentication for self-hosted Claude Managed Agents (beta) sandboxes changes when you use Managed Agents through a cloud platform. In that case the worker, the process that claims work items and serves sessions, authenticates with the cloud platform's credentials. It does so instead of using the environment service key, `ANTHROPIC_ENVIRONMENT_KEY`, which otherwise authorizes polling the work queue and submitting results.